A custom tool's name on the agent is the name your Go implementation must use when the Claude Managed Agents session tool runner executes it. Build the implementation with `toolrunner.NewBetaToolFromJSONSchema`, keeping that name, to get an `anthropic.BetaTool`. The result is handed to `client.Beta.Sessions.Events.NewToolRunner` in the `Tools` field of `anthropic.SessionToolRunnerOptions`.

```go
// runTests was built with toolrunner.NewBetaToolFromJSONSchema
opts := anthropic.SessionToolRunnerOptions{
    Tools: []anthropic.BetaTool{runTests},
}
```